**Stopping a habitual summary in the middle of a migration**

Devon, a database administrator, types `/compact` in Claude Code out of habit. During a multi-step schema migration he wants the full conversation kept, and a sticky note on his monitor hasn't worked.

A `PreCompact` hook runs before compaction and can block it. With the `manual` matcher, which fires for `/compact`, his command hook looks for a marker file he creates at the start of a migration:

```bash
if [ -f "$HOME/migration-in-progress" ]; then
  echo "Migration running: finish it before compacting" >&2
  exit 2
fi
```

Exit code 2 blocks the compaction, and for a manual `/compact` the stderr message is shown to him. Returning JSON also blocks:

```json
{ "decision": "block" }
```

If he later extends this to `auto`, blocking a compaction that is recovering from a context-limit error makes the current request fail.